Setup tokens and certificate authorities (CAs) are linked on a Claude Enterprise MCP tunnel. An install, meaning one copy of the tunnel stack on a cluster or host, brings one additional CA to the tunnel when it is set up with a setup token. That CA counts toward the tunnel's maximum of two. On Helm, the setup token is held in the `tunnel-setup` Secret, and setup stores the CA and server certificate in the `mcp-tunnel` Secret.